At a logistics firm, drivers carry company-issued iPads while dispatch managers use their own iPhones. Tomasz, the mobility administrator, doesn't want one set of controls for the fleet and nothing at all for the personal phones. He also wants sign-in rules to come from the company's Microsoft identity system.

Claude for Intune, the managed version of Claude for iOS available with an Enterprise plan, covers both groups. It supports Intune app-protection policies, and IT teams can apply them to the app on company-owned and employee-owned iPhones and iPads alike. It also supports Microsoft Entra Conditional Access.

Tomasz creates an app-protection policy in the Microsoft Intune admin center that includes Claude for Intune and assigns it to everyone who will use the app. To select the app in a Conditional Access policy, it must first be registered in the firm's Entra tenant, which granting admin consent does.